**My `.mcp.json` wraps everything in `mcpServers`, so I assume `.lsp.json` wants an `lspServers` wrapper at the top?**

It doesn't. In a Claude Code plugin, `.lsp.json`, the file that declares language servers, has no wrapper object. Each server name sits at the top level and maps straight to its configuration:

```json
{
  "gopls": {
    "command": "gopls",
    "args": ["serve"],
    "extensionToLanguage": {
      ".go": "go"
    }
  }
}
```

Put the binary's name in `command` and its arguments in `args`. The `extensionToLanguage` map must contain at least one file extension, and every extension starts with a dot, so write `.go` and not `go`. The name `lspServers` belongs to a key in the plugin manifest, `.claude-plugin/plugin.json`.